# Code review: preparing a Claude Code marketplace repository for organization sync

The pull request under review adds a meta-plugin (a plugin that gathers skills defined by other plugins) to a Claude Code plugin marketplace on github.com. The team also plans to use organization sync, which distributes a marketplace through Organization settings on claude.ai on Team and Enterprise plans.

**Comment 1: the skill link is fine.** The author ran this from the meta-plugin's directory:

```bash
ln -s ../../shared-plugin/skills/foo ./skills/foo
```

The target belongs to a sibling plugin in this marketplace, so Claude Code puts the target's content into its cache where the link was. Contributors on Windows should create such links with `mklink /D` in an elevated Command Prompt, or turn on Developer Mode.

**Comment 2: remove the template file from Git LFS.** The plugin reads this file, but Claude Code's clone of a marketplace or plugin repository never downloads LFS content. Users who add the marketplace through git would get a pointer file.

**Comment 3: move `bin/format`.** claude.ai refuses any plugin with a `bin/` directory at its top level, with an error that begins `Plugin contains a top-level bin/ directory`. The remaining plugins in the marketplace would still sync, but this one would not. Relocate the executable to `scripts/` and have the hook or MCP server config refer to it as:

```text
${CLAUDE_PLUGIN_ROOT}/scripts/format
```

**Comment 4: check visibility and sources.** The repository is public at the moment. Organization sync demands more than `/plugin marketplace add` does: a marketplace repository on github.com or gitlab.com has to be private or internal. It also accepts only some plugin source types, so confirm that each entry uses an accepted one before merging.